**Is the cookbook's history-pruning recipe safe to copy for the Claude API?**

*I want to trim old turns on the client to save input tokens. The cookbook has a recipe, so I assume any edit it makes is allowed.*

Don't assume that. The authority on which conversation history edits are valid on the Claude API is the Preserved thinking page. The client-side prune recipes, where your own code removes content from the history, appear in both the cookbook and the cost guide, and neither set accounts for that page. A recipe being published is therefore no proof that its edits are valid. Check each edit you plan against the Preserved thinking page, and follow that page if a recipe disagrees with it.